`errors.jsonl` is the sidecar file in a Claude eval harness that holds attempts which never produced a scorable output. Each entry carries a failure class: harness/serving error, timeout, or served-model mismatch (the model that answered was not the one requested). These attempts never belong in `results.jsonl`. Written there, they would occupy the `(case, rep)` slot, meaning one repetition of one test case, block the run from resuming that slot, and score a plumbing problem as a model failure.